**My app lets people change models mid-session. Can my code hear about a switch before it happens, and learn where the request came from?**

Register a `PreModelSwitch` hook. In the TypeScript Agent SDK it fires before a requested model switch takes effect. The `PreModelSwitchHookInput` names both ends of the change in the strings `from_model` and `to_model`, and it also includes `requested_model`, which is a string or `null`. The request's origin is in `source`, limited to `"command"`, `"picker"` or `"sdk"`. To react after the session's model has changed, use the companion `PostModelSwitch` hook, whose `source` can additionally be `"auto"` or `"resume"`.

```typescript
function beforeSwitch(input: PreModelSwitchHookInput) {
  console.log(input.source, input.from_model, input.to_model, input.requested_model);
}
```